Switching off **Offline access** on an app's **Permissions** tab can make refreshes fail for people who signed in with Claude, which is in beta. The effect is reversible: after the setting is enabled again, any refresh token that remained valid is accepted once more. The error seen in the meantime is the same one that a failed client assertion produces, so check both causes when a refresh returns `invalid_client`.